**Four origins of a Skill in the Anthropic Terraform provider**

A Skill can come from four places. It may be resolved from an installed plugin (`"plugin"`), be a sample that Anthropic published (`"anthropic_example"`), be a shared, read-only Skill published by Anthropic (`"anthropic"`), or be written by the platform user and kept private to their workspace (`"custom"`). The public-beta Anthropic Terraform provider reports which case applies in `type`, a read-only string inside the nested `source` object of every entry in the `items` of the `anthropic_skills` data source.

```hcl
data "anthropic_skills" "few" {
  max_items = 5
}

output "where_from" {
  value = data.anthropic_skills.few.items[*].source.type
}
```